# How to fix `ZoomVideoSDKDelegate not found` and connect an Android phone

These steps follow the Flutter troubleshooting guide in the Video SDK skill of Zoom's partner-built Claude plugin. They take a Zoom Video SDK Flutter app from a failed Android build to a connected physical device.

**1. Recognize the error.** The build fails in generated plugin registration, and `us.zoom.sdk.ZoomVideoSDKDelegate` is reported as missing.

**2. Add the dependencies.** Put the Zoom Video SDK Android dependencies in the host app module, which is `android/app/build.gradle.kts` or its Gradle Groovy equivalent. The guide calls for this even when the project uses a local plugin path dependency.

**3. Rebuild.** Once the dependencies are in place, run these three commands:

```bash
flutter clean
flutter pub get
flutter build apk --debug
```

**4. Check that the phone is visible.** ADB, the Android Debug Bridge, connects the development machine (the host) to the phone. List the devices:

```bash
adb devices
```

An empty list calls for two checks: verify that USB or Wireless debugging is enabled, and verify that the phone trusts the host.

**5. Complete both wireless steps.** Wireless debugging needs `adb pair` first and `adb connect` second. The guide says to complete both.

**6. Recover from a dropped connection.** When the connection drops, rerun the connect command and confirm the result:

```bash
adb connect <ip:connect-port>
adb devices -l
```

Replace `<ip:connect-port>` with the IP address and connect port for the phone.